`/fork` makes a copy of a Claude Code session, and v2.1.246 fixed it to copy the full conversation from a session that itself started as a copy and hadn't recorded a new prompt since. That covered an attached `/fork` copy, a session reattached after `←` or `/background` moved it to the background, and one started with:

```bash
claude --resume <id> --fork-session
```

Previously, `/fork` there printed the normal confirmation but started the copy with an empty conversation, and backgrounding such a session with `←` or `/background` lost the conversation the same way.